Correct answers and compliant JSON can both be had from Claude Sonnet 5.5 by separating reasoning from formatting, but testing showed that the cost and the latency of doing so were very high. A task like totaling figures from a document is handled by asking first for the answer and then, in another Claude API call, for the JSON. That technique is splitting the request in two.